**Models that support prefix checks**

Prefix checks on thinking blocks, which compare the `system`, `tools`, and earlier messages preceding each returned block, are supported on nine Claude Platform models with preserved thinking. The model IDs are `claude-fable-5-2`, `claude-mythos-5-2`, `claude-fable-5-1`, `claude-mythos-5-1`, `claude-opus-5-6`, `claude-opus-5-5`, `claude-sonnet-5-6`, `claude-sonnet-5-5`, and `claude-haiku-5-5`. A request that sends thinking blocks back to one of these models is subject to the check.